Someone pastes a bare session identifier into a helpdesk bot at a travel booking company, and the bot has to work out where the conversation lives. Its author currently tries every endpoint until one answers.

In the Compliance API for Claude Enterprise, the ID prefix tells the two families apart. Local sessions, which run on users' machines, have IDs beginning `clls_` and are served under `/v1/compliance/apps/sessions/local`. Their `product_surface` is `cowork`, `claude_code`, `claude_science`, `claude_in_chrome`, or a value starting with `office_agents`. Remote sessions begin `cse_`, are served under `/v1/compliance/apps/sessions/remote`, and carry `cowork_remote`, `claude_tag`, or `claude_projects`.

The prefix is a fragile routing key: local session `id` values should be treated as opaque strings, since their format might change without notice. Storing `product_surface` next to each ID gives the bot a second signal. Coverage is stable for Cowork, Claude Code and Claude for Microsoft 365, and in beta for the other products.